Where does the traffic come from when you test a freshly deployed Claude Enterprise MCP tunnel? It comes from Claude, prompted by a person in your organization. Take a connector whose URL is `https://docs.abc123.tunnel.anthropic.com/mcp`. A member signs in to it from their connector settings in claude.ai and then asks Claude to use one of the tools it offers. That request to Claude is the test call for the tunnel.